Evaluating models so as to maximize business value and turning AI memory into a corporate asset are two of the subjects Rakuten lists for a talk about its company-wide AI work. The talk is billed as an account of what went well and what proved difficult, supported by "real examples from production." Rakuten calls the overall effort "AI-nization," and the talk is its Code with Claude session on that theme, as set out in the session's description.